The `/alts-brief` skill in Anthropic's Claude for Financial Advisors plugin treats performance metrics under the heading "pass through, never recalculate". It tells Claude to report four fund performance metrics, IRR, TVPI, DPI and RVPI, as the alts platform computed them and to cite the platform on the numbers. Claude may narrate and rank them, for example best and worst or early vs. mature. It must never recompute a metric or derive one that the platform did not return.